GitLab and Bitbucket users can find their products listed as other options in Anthropic's Engineering plugin, while GitHub is the one version control product whose MCP server the plugin includes. The plugin, published in the knowledge-work-plugins repository, describes workflows by tool category, so any MCP server of the right kind works. All three products belong to its Source control category, written in plugin files as the placeholder `~~source control`.